**`title`, `metadata`, `agent.tools`, `agent.mcp_servers` and `budget` in a session update**

An update to an existing Claude Managed Agents session can override four things: `title`, `metadata`, and the session-local `agent.tools` and `agent.mcp_servers`. `budget` follows a narrower rule. It holds the session's spend cap when one was set at creation, with the amount in cents ("500" is $5), and an update can only change it or remove it. `vault_ids` cannot be updated at all, and requests that set it are rejected.